**Comparison: feature names and tool identifiers in the Bitdefender connector**

The Claude marketplace listing for the Bitdefender connector describes its contents twice. One list gives feature names in ordinary words, and a second list, headed "Tools", gives the hyphenated identifiers of the tools that the connector exposes. The table pairs the two lists by the wording of their names.

| Feature named in the description | Tool identifier with similar wording |
|---|---|
| Link Checker | `link-checker` |
| Phone Number (a checker) | `phone-number-checker` |
| Password Generator | `password-generator` |
| Digital Footprint Checker | `digital-footprint-checker` |
| Product Recommendations | `list-products`, `get-product-details` |

Four of the five features have a single identifier that repeats their name. Link Checker, Password Generator and Digital Footprint Checker match word for word, while the Phone Number feature gains the word "checker" in `phone-number-checker`. Product Recommendations is the exception, since none of the six identifiers contains the word "recommendations". The two identifiers that mention products are `list-products` and `get-product-details`, and they bring the tool count to six against five named features.

Both lists describe the same collection, which the listing on claude.com presents as free. The listing says that these Bitdefender tools help users steer clear of three kinds of threat: malware, phishing attempts and counterfeit websites. A user can add the connector to Claude from the marketplace page, which offers an "Add to Claude" button that opens in a new tab.